**The `types[]` filter on session events (Claude Managed Agents, beta)**

`types[]` narrows a listing of a session's events to the event types that it names. It matters for dynamic workflows, where the agent starts workflow runs to handle work with many pieces, because the API offers no endpoint that lists those runs. Set the filter to two values:

```
workflow_run.created
workflow_run.status_ended
```

Each run appears with a created event, and each finished run also has an ended event. A run with the first event and without the second is open. Clients use this listing after reconnecting to a session.